# Troubleshooting the self-hosted Agent Proxy for Claude Code

**The proxy won't start, although the CA file is set.** Check the listener address. `SELF_HOSTED_AGENT_PROXY_LISTEN_ADDR` defaults to `:8080`, which binds all interfaces, and the Agent Proxy requires TLS for any listener that isn't on a loopback IP address. Configure TLS, or move the listener to a loopback IP address such as `127.0.0.1:8080`.

**TLS connections fail with a new or updated proxy.** The setting for this case is `SELF_HOSTED_AGENT_PROXY_DISABLE_STRONG_TLS`, which is `false` by default. With `true`, the proxy uses the TLS key exchange of earlier proxy releases, both with hosts and with programs running in sessions.

**A program in a session gets a 403 from the Claude API.** The program may be using another organization's API key. Claude Console API keys count as another organization's, because sessions run in your claude.ai organization, and the claude.ai setting that allows API keys from other organizations doesn't apply behind the proxy. Add the organization's full ID (a UUID) to `SELF_HOSTED_AGENT_PROXY_EXTRA_ALLOWED_ORG_IDS`, a comma-separated list with no default, on every copy of the proxy, and then restart the proxy. Add only organizations that you control, since every session behind the proxy can send data to any organization on the list. Some calls with a listed organization's key can still fail; run a program that needs them outside the session.

**You need to investigate further.** `SELF_HOSTED_AGENT_PROXY_LOG_LEVEL` accepts `info`, the default, and `debug`. Switch to `debug` for the investigation and return to `info` when it ends.

All of these are environment variables that the proxy reads when it starts, so a change needs a restart.